**Modernizing old code without changing its behavior**

To bring dated code up to current practice, start by having Claude Code spot what is outdated with "find deprecated API usage in our codebase". Ask for ideas next, as in "suggest how to refactor utils.js to use modern JavaScript features". The edit itself should state that behavior stays fixed: "refactor utils.js to use ES2024 features while maintaining the same behavior". A final "run tests for the refactored code" checks the outcome. Identifying, recommending, applying and verifying form Claude Code's four-step refactoring recipe.